**One message carries both the answer and the late output**

This `user` message does two jobs on the Claude API. Its first block answers `toolu_02`, and its second delivers the late result of an earlier async call:

```json
{
  "role": "user",
  "content": [
    { "type": "tool_result", "tool_use_id": "toolu_02", "content": "A result arrived." },
    { "type": "tool_result", "tool_use_id": "toolu_01", "content": "227 passed, 1 failed: test_login" }
  ]
}
```

The first block must be an ordinary result, never a running one. It responds to a `tool_use` block named `wait`, which came with a `stop_reason` of `tool_use`: a wait call.